# Design note: where sandbox configuration belongs in a TypeScript agent

An app built on the Claude Agent SDK for TypeScript can describe its sandbox, the restricted environment in which commands run, in two places: the `sandbox` option and the inline `settings` that it passes to a session. Where the two overlap in the cases below, the option is the place to write the value.

**Read access.** Version 0.3.345 changed what happens when inline `settings` contain an `allowRead` entry that lies inside the option's `denyRead`. That entry no longer applies, so we list the exception in the option's own `allowRead`.

**Turning off the filesystem rules.** Version 0.3.346 made `filesystem.disabled: true` in inline `settings` stop applying whenever the option lists any `credentials.files`. An app with such a list has to set the value in the `sandbox` option.

**Repositories.** Version 0.3.346 also added `sandbox.allowNewRepositories` to the `Settings` type. On macOS it lets sandboxed commands clone or create git repositories in the working directory.

**Delivery.** Version 0.3.345 added a way to hand inline `settings` and `sandbox` to Claude Code after it has started, keeping them off its command line:

```ts
settingsDelivery: 'initialize'
```

This value needs Claude Code 2.1.327 or newer. The same release deprecated leaving `settingsDelivery` unset, since a future release makes `'initialize'` the default. An app on an older Claude Code must update it or set `'argv'`.

**Startup failures.** Since 0.3.341, a sandbox that is turned on but can't start on Linux or WSL produces a warning. With `stream-json` output it arrives as a message in the conversation, and otherwise it is a line on stderr.